**Which part of the JuzPost plugin writes and publishes the posts, and does it check with me along the way?**

That is the social-media-scheduler skill, one of the two skills in the JuzPost - Social Media Scheduler plugin for Claude. It drafts, schedules and publishes social media posts with JuzPost, and its marketplace description includes a step of confirming with the user. The skill covers YouTube, Instagram, Facebook, TikTok, X, LinkedIn, Pinterest, Bluesky, Threads, Tumblr and WordPress. The plugin's other skill, setup, deals with connecting or reconnecting JuzPost, picking the workspace, and sign-in or access problems with the JuzPost tools.